**Q: We're moving our bootstrap server to a new address. My plan is to have the old server return the new `bootstrapUrl` in its JSON, or else change it in the Admin Console. Will either work?**

Neither will. In Claude Desktop on 3P, three keys that govern the bootstrap fetch, `bootstrapEnabled`, `bootstrapUrl` and `bootstrapOidc`, are MDM only. That label means that they can be set only in an MDM profile or the local configuration file. If one of them appears in a bootstrap server's response, the app ignores it, and none of the three is available in the Admin Console.

To point devices at the new server, update `bootstrapUrl` in your MDM profile or in the local configuration file. The same applies if you need to turn the fetch off or change the identity provider used for the bootstrap sign-in.